After upgrading the Anthropic Python SDK, or after pasting in an outdated example, a developer may find that a cached Claude request no longer runs because the beta object lacks a caching attribute. The working call drops the beta prefix entirely, since `client.messages` is where prompt caching lives:

```python
client.messages.create(**params)
```

The line to look for and replace is this one:

```python
client.beta.prompt_caching.messages.create(**params)
```

The message that signals this situation reads `AttributeError: 'Beta' object has no attribute 'prompt_caching'`.